**Why checking the scan verdict alone leaves gaps**

A filter on verdicts misses a scan that never produced one, and it misses plugins that declare an MCP server or CLI yet scanned clean. A minimal review job on the Plugins API (Claude Enterprise) therefore has three tests: `content_scan.assessment` is `fail`, `unknown` or `warn`; `content_scan.status` is `errored`; `reach` is `remote`. Keep `warn` unless all failed scans allowed in claude.ai are acceptable to you, because it can stand for one of them. Expect an `errored` plugin with a `null` `reason` to reappear every run until the compliance configuration blocking its scan is gone.